A developer is watching the output folder while a protocol draft is being built. After the title page and first six sections appear, she opens the file describing the drug under study, expecting it to show the finished protocol step, and suspects a bug when it does not.

In the clinical-trial-protocol skill of the anthropics/healthcare repository, this is expected. The output list for Step 2 (Protocol Foundation) names two created files, `waypoints/02_protocol_foundation.md` and `waypoints/02_protocol_metadata.json`. Under a separate heading, "NOT updated yet", it lists `waypoints/intervention_metadata.json` and says that the file will be updated after Step 4 completes. To check progress at this point, she should look at `02_protocol_metadata.json`, which holds the phase tracking for the protocol.